The README of Anthropic's Finance & Accounting plugin gives an example month-end close made of six commands for the sample period `2024-12`:

```
/journal-entry ap-accrual 2024-12
/journal-entry prepaid 2024-12
/journal-entry fixed-assets 2024-12
/reconciliation cash 2024-12
/reconciliation accounts-receivable 2024-12
/income-statement monthly 2024-12
```

In order, they generate accounts payable (AP) accrual entries, amortize prepaid expenses, book depreciation, reconcile bank accounts, reconcile the accounts receivable (AR) subledger, and generate the profit and loss statement (P&L) with flux analysis.